**`tags`**

`tags` is an optional parameter of the Claude API's Create Workspace endpoint, `POST /v1/organizations/workspaces`, and it holds user-defined tags for the Workspace. The value is a map of string key-value pairs. One naming rule applies to the keys: they may not begin with `anthropic`. The Workspace object in the response also includes a `tags` map.

```json
{
  "name": "Workspace Name",
  "tags": {
    "team": "research",
    "env": "staging"
  }
}
```